A DECIMAL, NUMBER or INT column is reported as `fixed` in Snowflake SQL API v2 results, a FLOAT or DOUBLE column as `real`, and a VARCHAR or STRING column as `text`. Thirteen other type names exist: `date`, `time`, `timestamp_ltz`, `timestamp_ntz`, `timestamp_tz`, `binary`, `boolean`, `variant`, `object`, `array`, `geography`, `geometry` and `vector`. Per the snowflake-api skill's reference in Anthropic's claude-tag-plugins repository, each column's name for its type appears in the `type` field of its `rowType[]` entry.